To keep users company while Claude reasons, the developer of a board-game rules chatbot rotates canned phrases such as "Checking the rulebook." Players find them hollow, and she would prefer to show something tied to their actual question.

A chat interface like hers is the case for a readable thinking summary. On the Claude API, the `display` field of the thinking configuration can be set so that a summary of the thinking streams to the application. There is a catch that depends on the model: on some models the summary arrives only when thinking ends, so it fills none of the wait. Before removing her placeholder, she should confirm the values her model supports and measure the time until a player first sees anything. Time to first text and time to finish go beside it, since a display setting can delay the answer itself.